Olu maintains a small logistics app and has Claude Code connected to Mantle, the Amazon Bedrock endpoint that serves Claude through the native Anthropic API shape. Some mornings he knows which model he wants before he starts, and on other days he changes his mind with a session already open.

Claude Code gives him a way to choose in each case. At launch, he passes the Mantle model ID to the `--model` flag:

```bash
claude --model anthropic.claude-haiku-4-5
```

Inside a running session, he uses the `/model` command. To make a Mantle model appear in the `/model` picker, he lists its ID in `availableModels` in his settings file, keeping in mind that the setting also limits the picker to the listed entries.

Mantle IDs begin with `anthropic.` and have no version suffix, and Olu can use only models that his organization has been granted.